While comparing outside firms that could help deploy Claude, a procurement analyst at a shipping company notices short labels under each firm's description. He needs to explain them in a shortlist for his manager.

The labels come from how the Claude Service partners directory (claude.com/marketplace/service-partners) is organized. It sorts partners into three tiers: Global Premier, Preferred and Select. The page shows a group of firms under a heading for each tier, in that order, and prints the tier beneath each entry. Accenture, for example, is marked Global Premier, Caylent is marked Preferred, and A.Team is marked Select.

A firm can carry a second label alongside its tier. Classmethod is shown as Preferred and also as "Reseller". For his shortlist, the analyst can record each firm's tier in one column and note the Reseller label separately where it appears.